Delphine teaches a Year 5 class and has a unit on volcanoes ending on Friday. She wants something the children can do with a pencil, on paper, that uses the unit's words, and she has no time to lay out a grid by hand.

Crossword Puzzle Maker, a plugin in the Claude marketplace made by Pagespool, is built for this. A user asks Claude for a crossword about a topic, about a list of words or about a person, and gets a sheet to print. Delphine can take either of the first two routes: name the topic, volcanoes, or hand over her own list, such as magma, crater and lava. To get the plugin, she opens its marketplace listing and uses the "Add to Claude" link, then makes her request to Claude.